Some jobs in Claude Managed Agents (beta) need particular hosts, package managers or MCP servers, and some need none of them. For an environment with limited networking, the matching settings are `AllowedHosts`, `AllowPackageManagers` and `AllowMcpServers`, and each should be set only if the work requires it. A job that needs none uses the bare form. In the C# call `client.Beta.Environments.Create`, that is an empty `BetaLimitedNetworkParams` inside the cloud configuration:

```csharp
Config = new BetaCloudConfigParams { Networking = new BetaLimitedNetworkParams() },
```